What stops a long list of tickers from launching an analyst session for all of them at once? Sam, a site reliability engineer reviewing the code, wants to find the limit and learn who controls it.

In the research-desk workshop for Claude Managed Agents, in Anthropic's cwc-workshops repository, the answer is `analyzeMany` in `src/lib/analysis.ts`. It is a bounded fan-out: a small worker pool over `analyzeTicker`, with a concurrency ceiling that the developer sets.

Sam has no stub to fill in here, because `analyzeMany` ships already implemented. Two parts of the app rely on it. The Scorecards tab has used it since Act 3, and the handler for the head of research's `dispatch_analysts` tool uses it in Act 5, the point at which the workshop suggests reading it.